**What happens when nobody picks a level**

A property-management tool uses Claude Sonnet 5 through the Claude API for two tasks: sorting tenant messages into "plumbing", "noise" or "billing", and drafting annual maintenance plans. Reviewing the code, a new engineer notices that neither call says how hard the model should work, and wonders what it does by default.

The setting in question is `effort`, the parameter that steers the depth of Claude Sonnet 5's adaptive thinking, in which the model decides how much to think. When omitted, it defaults to `high` for Claude Sonnet 5, both on the Claude API and in Claude Code. The one-word sorting job and the long plan have therefore been running at the same level.

Developers can choose a level for each workload. The engineer keeps `high` for maintenance plans and tests a lower level for message sorting.